**The "Verifying your work" block in CLAUDE.md**

"Verifying your work" is the example CLAUDE.md block in Anthropic's AI-native SDLC playbook (software development lifecycle), written by Louis Claxton and dated August 21, 2026. CLAUDE.md is part of the configuration that steers Claude in a repository. The block names three checks, a build, a test run and a lint run, and gives the healthy result for each. Claude is told to run all of them before calling a task complete.

```
## Verifying your work

- Build: make build (must finish with "Build succeeded")
- Test: make test (all green; never skip or delete a failing test)
- Lint: make lint (zero warnings)

Run all three before reporting any task complete, and paste the output.
If a test fails, fix the code, not the test.
```